# Design note: our own loop for browser and computer calls

**Context.** Our agent uses the beta browser toolset and computer toolset from the Anthropic Python SDK in the same request. The SDK's tool runner could run the agentic loop, but we are writing the loop ourselves, which means reproducing what the runner does for two toolsets. TypeScript names appear in parentheses.

**Dispatch.** A call arrives with a `toolset_name` of `browser` or `computer`. We find the instance whose own `toolset_name` (`toolsetName`) has the same value and answer the call through that instance's `tool_result` (`toolResult`).

**Failure tracking.** The tool runner's rule is narrow: after a call fails, only the later calls of that turn addressed to the same toolset are skipped. Our loop mirrors this with one failure flag for each toolset, kept per turn. Take a turn with a computer call, a browser call and a second computer call. If the first computer call fails, the browser call runs and the second computer call is skipped. A single shared flag would wrongly drop the browser call.

**Answering skipped calls.** A skipped call still gets an answer. The browser and computer toolsets each have their own skipped-call text, and we send the one that belongs to the toolset the call was addressed to.

**Ordering.** We expect no speedup from issuing several calls to one instance together. Within a toolset, calls execute one at a time, and that behavior has no off switch.

**State reports.** Our browser driver, the class that operates the browser, validates its own tab list. The SDK leaves tab ID uniqueness and tab count unchecked and confirms a single active tab only some of the time, yet the API refuses a report that violates those rules.